A customer outside the United States who is estimating what a Claude Team plan will cost should not rely on the dollar amounts in the Claude Help Center's billing article. Those amounts apply to US customers and leave taxes out, and the price, the currency and the way tax is handled differ from one region to another. The page that displays current pricing for the visitor's location is claude.ai/upgrade.